**Q: I've been out for two weeks and missed a lot of discussion. If I use the Type plugin with Claude, can I find out what my team decided and check it against the actual threads?**

Yes. Type is a shared team workspace, and its plugin's Claude marketplace listing says you can search discussions and catch up on decisions with links to the original threads. Those links let you open the conversation where a decision was made and read it yourself. The listing also says the Type plugin can bring together data from connected tools, and it gives two uses for that: campaign analysis and weekly business reviews.